**Claude Code: where it runs and how data is used**

Claude Code, Anthropic's AI coding agent, runs on the user's own machine and communicates directly with Anthropic's API. No third-party servers sit in between. For organizations under the Enterprise plan, Anthropic does not use the customer's code or prompts to train its models. Keep that plan condition attached when repeating the training statement, because the commitment as stated here is tied to Enterprise.